FreshTrak's expansion to other food banks at scale was the largest of Mid-Ohio Food Collective's unbuilt ideas, according to Anthropic's case study. Every food bank is its own organization, and every state has its own regulations for federal food programs like TEFAP and CSFP, so each deployment meant adapting the software by hand. Chief Innovation Officer Nick Davis said that until AI, this made it extremely difficult to scale to the next state or location.